Before approving a new data connection for Claude, a procurement manager at an insurer has to fill in a form listing exactly which categories of data the product contains. The product under review is Moody's Credit MCP, from the Claude marketplace.

Its listing names eight categories. On the entity side, the data includes global entity firmographics and identifiers, entity hierarchies and ownership structures, and detailed global entity financials. Firmographics are the descriptive attributes of a company.

On the credit side, the data includes Moody's Ratings credit ratings and research, as well as expected default frequency, a measure of default risk. The remaining three categories are economic data and research, news and media, and annual reports. The manager can copy these eight items onto the form as the data that the Moody's Credit MCP listing says is included.